Who is responsible for each job at the print shop changes during the week, and Marco, the shop's operations lead, wants a small tool that shows who owns a Zoom task and hands it to someone else.

In Zoom Tasks, those people are assignees. The Zoom plugin for Claude, a partner-built plugin in anthropics/knowledge-work-plugins, has a granular OAuth scopes reference that lists the permission string for each endpoint. Its Assignee table gives three scopes, each also available with an `:admin` suffix:

- Add assignees to a task: `tasks:write:assignees` or `tasks:write:assignees:admin`
- Get assignees of a task: `tasks:read:assignees` or `tasks:read:assignees:admin`
- Remove Assignee from task: `tasks:delete:assignees` or `tasks:delete:assignees:admin`

All three spell the resource as the plural `assignees`, including the delete scope. Marco's handover reads the current owner, removes them and adds a new one, so it needs the read, delete and write scopes.